Accounts, conversations, opportunities, people and users each have a search tool named after them in one Claude marketplace integration. That makes five in total: `search_accounts`, `search_conversations`, `search_opportunities`, `search_people` and `search_users`. All of them belong to the Salesloft integration for Claude, whose tagline reads "Query live data about deals, engagement, and pipeline".